A technical writer has a slide-making plugin turned on for his claude.ai account, and it keeps showing up in Claude Code while he edits Markdown in the terminal. He wants that one plugin off in Claude Code while his other account plugins keep loading.

Plugins that come from a claude.ai account load in Claude Code under the id `<name>@synced`, and each can be disabled individually. From the shell, he runs the following with the plugin's name filled in:

```
claude plugin disable <name>@synced
```

Inside a session, the **Installed** tab of `/plugin` does the same job. Either route writes `"<name>@synced": false` to `enabledPlugins`, the setting that says which plugins are on, at the user level.

One exception applies: a plugin that his organization requires can't be turned off this way.